"Confirm Event/State Handling" is step 4 of the Video SDK Windows runbook in the partner-built Zoom plugin for Claude, kept in anthropics/knowledge-work-plugins. It gives three instructions for a Zoom Video SDK app on Windows. Participant state should be keyed by user/session IDs. Subscribe and unsubscribe transitions should be reconciled for video, audio and share streams. Reconnect events and device-change events should be treated as "first-class state transitions."